A ski resort's developer is writing the error branch for a script that publishes a lift-inspection plugin. She wants a short list of failures after which that request left nothing on the server.

For uploads through Claude Platform's Plugins API (Create a plugin and Create a version), five statuses qualify. With `400`, `401`, `403` or `413`, the request stored nothing, and the script should stop until the cause is fixed. With `429`, the request also stored nothing; wait for the time given in `retry-after`, then send the upload again.

The list describes a single request. By default the SDK retries failed requests itself, so one call can send several, and an earlier attempt might have stored the files even though the last response says nothing was stored. After a final `429` from a retrying client, find out whether an upload was stored before resending.